**Q: Simulating 10,000 residents sounds expensive. How did Sim Francisco keep inference costs down?**

At first it didn't. The initial version of Sim Francisco, second-place finisher at the Claude Opus 4.8 Build Day hackathon, made a separate inference call for each of its 10,000 synthetic residents, which became costly. According to Tejas Prabhune, "Over time, Claude ran an evolutionary clustering algorithm it created itself," batching the residents into about 300 representative personas. The grouped version kept the same accuracy against Kalshi, Polymarket and historical results, and it cut inference cost by 10 to 100 times. The team's advice to other builders came from this experience: don't settle for the first approach that works, especially when it is expensive.